**Subagents in Claude Code**

Subagents in Claude Code are specialized AI assistants, each suited to a specific type of task. A subagent carries out its task in a context of its own and returns only a summary to the main conversation. That makes subagents the right tool for side tasks that generate a lot of material you won't reference again, such as search results, logs, or file contents. The bulky output stays with the subagent and does not flood the conversation you are working in.